With 1 turn in 10 following a pause, Anthropic measured the 5-minute prompt cache costing 54% more than the 1-hour cache on Claude Sonnet 5.5. At 1 turn in 20 the two were about equal, within run-to-run variation. Token counts place the crossover near 1 turn in 30 for Claude Sonnet 5.5 and Claude Opus 5.5, and identical write multipliers keep other current Claude models in that range. The 1-in-20 rule for switching to the 1-hour duration is set with a margin above this break-even.